Stopping requests and closing Safety Cases is the first step in deleting the user profile of an Enterprise Frontier Safeguards (EFS) customer who has a linked workspace on Claude Platform. The platform stops every request that carries the user profile ID. It then has the customer respond to open Safety Cases and waits for them to close. Timing matters because Anthropic might not read a response after the bucket is detached.